**Q: I can't predict how often people will step away mid-session. Does the 1-hour prompt cache get more expensive the more they do?**

Hardly at all in Anthropic's 20-issue triage tests. On Claude Fable 5.1, a session with the 1-hour cache averaged $3.09 USD with no pauses, $2.96 USD with 10% of turns paused, and $3.01 USD with every turn paused 6 minutes. On Claude Fable 5.2, the same three schedules came to $2.66, $2.82, and $2.61 USD.

Flat doesn't mean lowest. With no pauses, the plain 5-minute cache cost less than the 1-hour cache on both models: $2.42 USD on Claude Fable 5.1 and $2.18 USD on Claude Fable 5.2.